**Q: I'm new to the Claude apps gateway and see policies written with `cli:` in some places and `code:` in others. Which one do I use?**

Use `code`, which is the recommended key; `cli` is the legacy one. In a Claude apps gateway managed policy, either key holds the Claude Code settings for matching users, such as a rule that denies reading `.env` files, and the contents are identical. The difference is where they are enforced:

* `cli` applies in the terminal, the VS Code and JetBrains extensions, and the Agent SDK.
* `code` applies in all of those and can also cover Claude Desktop's Code tab, given a `desktop` key in the policy and setup on users' machines.

The `code` key needs Claude Code v2.1.296 or later on the gateway server, and a file that mixes both keys stops the gateway at boot.